A supplier quality specialist reading an investigation report wants to know whether anyone checked that the timestamps matched, or whether that was taken for granted. For reports produced with the `root-cause-capa` skill in Anthropic's Claude for Manufacturing plugin, the instruction to Claude covers both order and reporting. Time alignment is to be verified before any pattern check is run, and the result is to be reported as part of the evidence appendix rather than as an assumption.

The order matters because, in the skill's words, a wrong timeline produces a "spurious correlation stated confidently", which is worse than producing nothing. The specialist should look in the evidence appendix for the alignment result. The skill's procedure also calls for naming the timezone used, confirming agreement on an event visible in two systems, and stating the residual uncertainty.